**Can I add a reviewer notes field to my EFS Safety Case response JSON?**

Don't, because an extra field causes the whole response to be dropped. A Safety Case is the possible misuse that automated review flags under Enterprise Frontier Safeguards (EFS) on Amazon Bedrock, and its response file accepts six fields only: `schema_version`, `case_id`, `submitted_at`, `determination`, `policy_categories` and `verdicts`. A response that finds no violation looks like this:

```json
{
  "schema_version": 1,
  "case_id": "<id from the Case file>",
  "submitted_at": "2026-12-17T19:12:40Z",
  "determination": "no_violation",
  "policy_categories": [],
  "verdicts": []
}
```

Take `case_id` from the Case file, and save the response in the bucket as `review-responses/CASE_ID.json`, using that same ID in the name.